**A setting that silently does nothing**

Ravi set up a database cleanup procedure as a Claude Code skill, a `SKILL.md` file of instructions, and meant it to run only by hand. No warning has appeared, yet Claude can still trigger the skill on its own. His frontmatter, the YAML block at the top of the file, contains `disable_model_invocation: true`.

The field name is wrong. A Claude Code skill frontmatter field must match the documented name exactly, hyphens included, and Claude Code ignores a field it doesn't recognize without reporting an error. The absence of a message therefore doesn't confirm that a setting took effect. The correct line uses hyphens:

```yaml
---
description: Clean up the test database
disable-model-invocation: true
---
```

When a skill setting seems to have no effect, Ravi now compares each field name with the documented one, character by character.